**Who decides whether an HTTPS site may reach a local app or device**

The decision about whether an HTTPS site may reach an app on your computer or a device on your network belongs to you, the person browsing. You are asked at the moment the site makes its first attempt, and you choose to allow the access or not. This ask-on-first-attempt behavior is how the built-in browser in Claude Desktop handles local network access.